**Q: I'm about to add the first managed settings file to a server that people use through Claude Desktop SSH sessions. Anything to watch for?**

Yes. When a remote machine has no managed settings file or MDM policy for Claude Code yet, adding managed settings can cause limits from Claude Desktop's own policies to stop applying in Claude Code. To keep Desktop's limits in effect, include this key in the settings that you add:

```json
{
  "parentSettingsBehavior": "merge"
}
```

If your organization also delivers server-managed settings, Claude Code reads `parentSettingsBehavior` from them alone in the sessions that they govern, so the value on the machine doesn't count for those sessions. The key lets more through than Desktop's limits, so review what else it admits before you apply it to those sessions.